A developer who wants Claude to pace its token spend across a multi-step agentic loop should check two things first: that the integration calls the Messages API, and that the chosen model is one of the select models with support, for example Claude Haiku 5.5 or Claude Opus 4.8. If both hold, the Claude Platform feature to use is task budgets. Its status is beta rather than part of the standard API, and the Messages API is the only API that offers it.